# Worked example: a five-parameter request in design-space-explore

Suppose an engineer has a part open in Autodesk Fusion and asks for variants across five parameters, each at five values. The design-space-explore skill of the Claude for Manufacturing plugin prescribes the following handling.

**First, the parametric check.** Claude is told to read the model's parameters and report which are driving dimensions, meaning the ones that actually drive geometry. If one of the five is not, Claude is to stop and say so rather than produce variants that silently ignore it. The procedure is in `reference/parametric-check.md`. In this example all five pass.

**Second, the plan.** Five values on five parameters gives 5 × 5 × 5 × 5 × 5 = 3,125 combinations. Claude is to lay out the parameters, the ranges, the step or sampling strategy and that count in plain terms, then wait for an explicit yes. Nothing is generated before the engineer agrees. The skill regards a batch of 200 variants nobody asked for as the obvious failure, and this request is far larger.

**Third, generation.** Each confirmed parameter set is applied to the existing model, and after each one the skill verifies that the model regenerated without error. The sequence (open, save-as-new, apply, untouched-check) is documented in `reference/adapt-prior-model.md`. The plugin's `rfq-to-quote` skill uses the same mechanism to adapt a prior part's model.

**Fourth, a failure.** Suppose a feature fails to rebuild at the extreme end of one range. The skill treats this as expected and not as a bug, because such failures and self-intersecting geometry happen routinely. The batch continues, and the failure is reported against that variant along with what failed.